More than nine attempts in ten passed for one model, and fewer than two in three for its predecessor, across 79 scripted agent tasks tried five times each. The exact results were 91% to 93% for Claude Haiku 5.5 at `medium` effort (October 8 and 9, 2026) and 63% for Claude Haiku 4.5 (October 8). Settings were not matched, since each model ran as served, and the scores rest on Claude Sonnet 4.6's grading. The tasks, covering eight areas such as memory, multiagent and long-context work, form Anthropic's internal Claude Managed Agents task set.